Priya, a software architect, has concluded that asking a model for one large structured object in a single pass is unreliable for her product. She wants an example of a team that broke such a job into smaller steps.

n8n did this for its AI Workflow Builder, the chat tool that turns a description into an automation. An n8n workflow consists of nodes that must be found, connected in order and configured. Having the model generate the workflow's JSON directly proved hard, because it had to grasp the full schema, node definitions and connection logic at once.

According to the Claude customer case study on n8n, the team shifted to a tool-based architecture: Claude adds nodes one at a time, connects them and configures them through discrete function calls. JP van Oosten, who manages n8n's AI engineering, described the process as "much more digestible for the model."